# Queues, Recordings and Regions in the Zoom Contact Center API

The partner-built Zoom plugin in the GitHub repository anthropics/knowledge-work-plugins includes an endpoint inventory for the Zoom Contact Center API. It mirrors Zoom's official API Hub OpenAPI document and groups operations by tag, a label for a product area. Each operation has an HTTP method, a path and an operation ID, which is its name in the OpenAPI document. The Queues tag holds 35 operations, Regions holds 7 and Recordings holds 4. All of their paths begin with `/contact_center/` and sit under the base URL `https://api.zoom.us/v2`.

Queues and regions share one pattern: a collection path for listing and creating, and an item path for reading, updating and deleting. GET `/contact_center/queues` (`listQueues`) lists queues, and POST on that path (`queueCreate`) creates one. At `/contact_center/queues/{queueId}`, GET is `getAQueue`, PATCH is `queueUpdate` and DELETE is `queueDelete`.

Regions repeat the shape with capitalized operation IDs. The path `/contact_center/regions` accepts GET (`ListRegions`) and POST (`CreateARegion`). A single region at `/contact_center/regions/{regionId}` is read with GET (`GetARegion`), updated with PATCH (`UpdateARegion`) and removed with DELETE (`DeleteARegion`).

Recordings have a narrower surface at the top level. GET `/contact_center/recordings` (`listRecordings`) lists them, and DELETE `/contact_center/recordings/{recordingId}` (`deleteRecording`) deletes one. The Recordings tag contains only GET and DELETE operations.

Scope names are defined per operation and are often granular, so the inventory advises checking the API Hub operation page for the exact scopes before implementing a call.